**Troubleshooting helper status and cleanup in async subagents**

These entries apply to the async subagents pattern in the Claude Cookbook recipe "Async multi-agent orchestration" (June 2026), which runs on the Anthropic Python SDK and `asyncio` with `claude-opus-4-8`. In it, a lead agent spawns helper agents as background tasks and exchanges messages with them through a hub.

**Every helper shows `active` just after spawning.** This is expected. `create_subagents` does not wait for results. It returns at once while the helpers work in parallel with the lead. In the sample run with Claude Opus 4.8, the `get_status({})` call made right after the spawn reported helper1, helper2 and helper3 as `active`.

**It is unclear whether a report reached the lead.** Check the result of the helper's `send_message` call, which names the recipients that received it. For example, `send_message({'recipient_ids': ['lead'], 'content': 'done, slept 1s'})` returned `delivered to ['lead']`.

**Helpers are still around after reporting.** The demo tells them to wait for further instructions, and each one in the sample run followed its `sleep` and `send_message` with a `wait_for_message` call. The lead ends that wait by dismissing them. The call `kill_subagents({'subagent_ids': ['helper1', 'helper2', 'helper3']})` returned `cancelled: helper1, helper2, helper3`. When no listed ID matches a running helper, the handler answers `no matching active helpers`.

**The lead's run ended before it dismissed anyone.** `run_spawn_lead` covers this case by wrapping the lead's run in `try`/`finally`. Any task left in `helpers`, the dictionary of helper tasks, is cancelled and awaited:

```python
finally:
    for t in helpers.values():
        t.cancel()
    await asyncio.gather(*helpers.values(), return_exceptions=True)
```